**Q: The rule is already in `SKILL.md`, yet Claude skipped it. What's left to change in my Agent Skill?**

A rule can be present in an Agent Skill and still not be prominent enough. Consider a Skill that mentions filtering out test accounts, where the Claude instance using it writes a regional sales query with no such filter. Share the current `SKILL.md` and that observation with the Claude instance helping you refine the Skill. It might recommend:

- Reorganizing the content so the rule stands out more.
- Strengthening the language, such as "MUST filter" in place of "always filter".
- Restructuring the workflow section.

Apply the refinements, then retest on similar requests with an instance that has the updated Skill loaded.